**Four things the merchant agent can render out of the box**

Metrics, a digest, a preview of a change and suggestion chips are the four kinds of UI that the merchant agent in anthropics/commerce-agents can show with no added component. The model produces them by calling `present_metrics`, `present_digest`, `present_change_preview` and `present_suggestions`. The repo calls such tools presentation components, and the merchant set, half the size of the shopping agent's eight, lives in `merchant_agent/enrichment.py`.